**Q: So I can see which roles a group has through the Anthropic Terraform provider's groups data source, and I assume I can change those attachments through the same API?**

You can see them, but you can't change them there. In the `anthropic_beta_rbac_groups` data source of the Anthropic Terraform provider (public beta), each item has `role_ids`, a List of String containing the RBAC Role IDs attached to that RBAC Group. RBAC means role-based access control. Role attachment is managed in the admin settings and is read-only on this API. To attach a role to a group or remove one, make the change in the admin settings, and use `role_ids` only to read which roles are attached.